**Identifying a workspace nobody recognizes**

On Monday morning, a property-management platform's alerting bot flags Claude spend from a workspace ID that isn't in its inventory. The on-call developer lists the organization's workspaces, doesn't see the ID, and suspects that someone created and removed one.

A simpler cause is worth checking first. In a Claude Console organization, the default workspace has a real `wrkspc_` ID that appears in rows from the beta Usage and Cost Analytics API. The List Workspaces endpoint leaves the default workspace out unless the request passes `include_default=true`.

There are two fixes. For the immediate question, pass the unfamiliar `workspace_id` to the Get Workspace endpoint. The default workspace returns:

```json
"name": "Default"
```

For the bot, build the inventory with `include_default=true` on List Workspaces, so the default workspace's ID is already known when its cost rows arrive.